Image processing, honesty, long-context handling, multilingual tasks, coding and reasoning form the list of strengths that Anthropic attributes to its current models. A team whose product reads images, serves users in several languages or works over very long inputs is therefore asking for things these models excel at. The latest lineup on Claude Platform consists of Claude Haiku 5.5, Claude Sonnet 5.6, Claude Opus 5.6 and Claude Fable 5.2.